**`tool_choice` left at `auto` instead of forcing**

`auto` is the `tool_choice` type to keep when avoiding forced tool use (the `any` and `tool` types) in the Claude Messages API. It works on every model, and Claude can think or explain before it calls a tool. Pair it with the technique that suits the goal. For a call to one specific tool, ask for it in a `user` message and check for a `tool_use` block, since Claude might answer without it. For schema-matching tool inputs, use strict tool use. For a fixed JSON response shape, use structured outputs.